**Q: I count every `slack_user` sender in Compliance API remote session transcripts as a human. That's safe, since bots show up as `slack_bot`, right?**

Not quite. In the Claude Compliance API's remote session messages response, a `slack_user` sender on a `poll_event` delivery (an event delivered to the session) stands for a Slack user account. That is usually a person, but an app's bot user has such an account too, so a bot can appear under this type. The `user_id` field holds the account's Slack user ID.

Edits and deletions need care as well. On those events, the `slack_user` sender is the author of the message, so read the ID as the author's rather than as a record of who made the change.